Someone browsing the Claude plugin marketplace on claude.com for coverage of Polars lazy scan, PyArrow, Parquet, Arrow IPC or schema validation will find all five subjects named together in a single listing. That listing is marked as Anthropic verified, and the plugin it presents is called Pyvar Arch Data Ingestion.